**Q: Just confirming: even with Gusto or QuickBooks Payroll hooked up, I'm still the one who submits payroll?**

Yes. In Anthropic's small-business plugin, the payroll-prep skill leaves Gusto's `run_payroll` tool alone and describes it as the owner's button, in Gusto. The owner submits in both systems. What Claude can do beforehand differs between them. With Gusto it can stage the approved run. The QuickBooks Payroll connector, the skill says, holds reads (roster, rates, schedules, readiness and last run) but has no write for staging a run. There the outcome is a validated run sheet that you key in yourself, which the skill attributes to what the connector holds today and does not consider a lesser path.